Drafting a setup guide for a garden-design tool, a developer has to state what an AWS account needs before Claude Opus 5.6 will answer on Amazon Bedrock. Her draft lists credentials and model access and stops there.

A third line belongs in the guide. Claude Opus 5.6 is one of the Covered Models, a group that requires 30-day data retention unless the customer qualifies to use them with zero data retention. Until Anthropic or AWS has confirmed that the account can use Claude Opus 5.6 with zero data retention, the model runs only in a data retention mode that retains prompts and responses. `aws_review` is one such mode.

The guide can therefore say that retention must be on by default, with instructions on the model's card in AWS's Anthropic model cards. Readers who need zero data retention should ask their account team whether they qualify.